A script-driven creator clip with voice and lip-sync is one format, and a motion-only beat (an OOTD reveal, b-roll, animated stills with text overlays added in post) is another, yet users may call either one a "UGC video". Because both readings are legitimate, Claude must not settle on speech or silence without saying so. Surfacing that choice is one of the cardinal rules in the `quickdesign` skill, which covers media generation through QuickDesign's CLI.